Claude keeps recalling an outdated launch date in a product team's Slack channel, and a recurring weekly job needs a new time. The project manager looks for a settings form and finds none. In Claude Tag, which runs Claude in Slack, channel memory and routines are changed by talking to Claude in the channel, so she tells Claude there about the new date and the new schedule.

Oversight works differently. Owners can review routines and memory on the **Scheduled work** and **Memory** tabs of the **Activity** page, which is where an Owner goes to see what a channel has accumulated. Only an Owner can edit or delete memory entries. If the project manager wants the stale entry deleted and is not an Owner herself, she asks an Owner of the Claude organization to remove it.